The clinical-trial-protocol skill from Anthropic's anthropics/healthcare repository calls for compliance with the General Data Protection Regulation (GDPR) if a trial has EU participants or sites. It lists a Data Processing Agreement between sponsor and sites, and participant rights of access, rectification, erasure, data portability and restriction of processing. The legal basis for processing is participant consent and legal obligations, meaning regulatory requirements. The protocol specifies a retention period, which per ICH-GCP is a minimum of 2 years after last approval, or longer per regulations. A Data Protection Officer is appointed if required.